**The `scope` parameter on a sign-in with Claude refresh**

`scope` is optional on a refresh in signing in with Claude, a beta service on Claude Platform. When sent, it can be narrower than the original grant, and it should contain only scopes that the person approved. After a sign-in approved with `openid email profile offline_access`, for instance, a refresh could name fewer of them. When `scope` is left out, the app gets every approved scope that is still turned on for it, and this works after a narrower refresh too.